# Design Note: Adding an AI Diligence Statement to a Team's Report Template

**Proposal.** Reports produced with help from Claude or another AI tool end with an AI diligence statement, which acknowledges AI's role and names the person responsible for the result.

**Rationale.** An organization needs transparency in order to become fluent with AI. Where people find it scary to disclose AI use, the environment is unlikely to be conducive to transformation. A standard place in the template makes the statement part of the workflow instead of an afterthought.

The benefits reach both the author and the team:

- The audience gains trust, seeing that AI was used thoughtfully.
- The documented verification process demonstrates the author's professional judgment.
- The author is protected by a clear record of their role in the final output.
- The organization learns, because visible AI use lets teams develop shared standards.

**Template fields.** The block follows the five elements that a statement should include.

```
AI diligence statement
1. What AI assisted with:
2. Which AI tool was used:
3. What I reviewed, and my general involvement:
4. What I changed:
5. Who is responsible:
```

Authors may turn the fields into prose, provided that all five remain covered.

**Background for team members.** The statement relates to Diligence in the 4D framework for AI Fluency. For an introduction, Anthropic's course "AI Fluency: Framework and foundations" includes a video about the importance of diligence.

**Rollout.** Managers include the statement on their own deliverables, which signals that disclosure is a professional norm and not an admission of weakness.